Staring at fifteen minutes of proxy output, a developer at a solar installer wants to know which exact words would show that encryption setup is what blocks Claude from the site-survey MCP server. The connection to Anthropic has already been checked.

In a Claude Enterprise MCP tunnel, the second point of failure is the TLS handshake between Anthropic and the proxy. When it fails, the proxy logs `tls handshake failed` or `refused inner TLS handshake`. On Docker Compose, read the log from the deployment directory and look for either phrase:

```bash
docker compose logs --since 15m mcp-proxy
```

Either message places the failure at the handshake, and the developer follows the troubleshooting for that message. The next point to check is the proxy's routing to the MCP server. Research preview tunnels need release 3.0.0 or later.